An independent logistics consultant is about to pitch a cautious new client. Before choosing a visual style for the deck, he wants to know whether a calm, sea-inspired look is meant for that kind of work or for something more casual.

He checks Ocean Depths, a theme in Anthropic's theme-factory skill in the anthropics/skills GitHub repository. The theme's file, ocean-depths.md, has a heading called "Best Used For," and it names four uses: corporate presentations, financial reports, professional consulting decks and trust-building content.

His pitch fits that list twice. It is a professional consulting deck, and its purpose is to build trust with someone who hasn't worked with him before. If the client later asks for a financial report or a corporate presentation, the file recommends Ocean Depths for those as well.